"My numbers don't match Anthropic's," writes a developer of a sheet-music practice coach, after running the sample loop that tries one prompt at five spending settings. A mismatch is expected. The loop is an effort sweep, where effort sets how many tokens Claude spends on a response, and its Python code passes `model="claude-opus-5-6"`. The counts that Anthropic published, such as 655–722 output tokens at `xhigh`, are ranges from three runs on a different model, Claude Opus 5.5. Each model is calibrated differently, and counts depend on both the prompt and the model, so the published ranges are an illustration and not a target. For the practice coach, the useful figures come from sweeping real student questions on the model that the app calls and averaging across many prompts.